**I've worked on retention forecasts for years, and my understanding is that the stats skill in Anthropic's data plugin steers Claude toward giving a range instead of one number. Do I have that right, and what would the wording look like?**

Yes. The statistical-analysis skill in the data plugin, published in anthropics/knowledge-work-plugins, tells Claude to prefer ranges over single point figures as a way to avoid false precision, that is, numbers that suggest more certainty than is warranted. Its example phrasing is "We expect churn between 4-6% based on historical patterns". That sentence stands in contrast to the skill's cautionary example, "Churn will be 4.73% next quarter", which commits to one exact value.